# Design note: a background task panel built on the Python Agent SDK

**Goal.** Show one row per background task, meaning work tracked outside the main turn such as a backgrounded Bash command, a subagent or an MCP tool call moved to the background.

**Live updates.** Rows are keyed by `task_id` and refreshed from `TaskProgressMessage`, a `SystemMessage` subclass that arrives periodically while a task runs. The row displays `description` as the current status and `last_tool_name` as the most recent tool. That field and `tool_use_id` default to `None`, so the panel tolerates blanks. `uuid` and `session_id` are stored but not shown.

**Token column.** The `usage` value reports tool calls, elapsed time and tokens. For subagents, `total_tokens` reflects the latest API request on a progress message and the final API request on the closing `TaskNotificationMessage`. The column is therefore labelled "last request" for subagent rows.

**Extras read from `data`.** Two values come from the notification's `data` dict, and each can be absent:

```python
ms = message.data.get("duration_ms")
links = message.data.get("resource_links")
```

| Key | Meaning | Minimum version | Absent when |
| :- | :- | :- | :- |
| `duration_ms` | Milliseconds a shell command ran | Claude Code v2.1.334 | The CLI couldn't time the command, as when it failed to start |
| `resource_links` | Files a backgrounded MCP call returned by reference, added on `"completed"` | Python Agent SDK 0.2.150 and Claude Code v2.1.257 | The result had no links, or the task isn't an MCP tool call |

`resource_links` has no dataclass field, and `data` is inherited from `SystemMessage`. Its entries and limits equal those of `resourceLinks` on `UserMessage.tool_use_result`. The CLI bundled with SDK 0.2.150 already meets the v2.1.257 requirement.